Client authentication at `auth.claude.com` follows a variation of `private_key_jwt`, the method associated with RFC 7523. In Claude Platform OAuth (beta), the credential is a client assertion, a signed JWT. What makes it a variation is who produces that JWT: the app's identity provider issues and signs it, and the app does not. On receipt, `auth.claude.com` verifies the assertion against two things, the keys registered for that issuer and the app's settings.